**Which Confluence body format can be produced from which**

To obtain `storage` format in Confluence Cloud, the input can be `atlas_doc_format` or `editor`. Producing `atlas_doc_format` is supported from `storage`. The formats `editor`, `export_view`, `styled_view` and `view` can each be generated from either `atlas_doc_format` or `storage`. An `editor` body has `storage` as its single listed target. These are the conversions that the confluence plugin's API reference in Anthropic's claude-tag-plugins repository gives for the asynchronous v1 call `POST /rest/api/contentbody/convert/async/{to}`.